Halfway through writing a TypeScript loop that matches each click and keystroke Claude asks for to a result message, a developer at a concert ticketing company wonders whether this plumbing already exists. Her product checks seat maps on venue websites.

For Python and TypeScript it does. The recommended starting point for Claude's browser use tool, which lets Claude drive a browser her application runs, is the SDK's browser toolset class. The class is in beta, and the SDK's tool runner (also beta) can drive it.

Her hand-written loop is the manual alternative. On that path she declares `{"type": "browser_toolset_20260801"}` in `tools`, runs Claude's calls in order and answers every one herself. The tool runs on Claude Opus 4.8 and later, Sonnet 5 and later, Haiku 5.5, and Fable and Mythos models, and is unavailable in Managed Agents.